The Secret named `cma-server-upstream` supplies a model gateway's key to self-hosted Claude Managed Agents servers on Kubernetes. It has another name if the server values file sets `earlierNames: true`. Store the key under the variable name that `credentials.env` gives, so `env: { var: LLM_GATEWAY_KEY }` calls for an entry named `LLM_GATEWAY_KEY`. The server chart then passes that variable to the servers. Add the entry before `helm install` or `helm upgrade`, because a new server pod doesn't start while it's missing. In the Compose stack, passing the variable to the server is your job.